**A plugin flagged for a scan error night after night**

A nightly security job on the Claude Enterprise Plugins API may report one plugin for a scan error in every run. One cause is a compliance configuration that prevented the plugin's scan. While it is in place, the result does not clear, and the error test keeps matching. You can recognize this case in the plugin's `content_scan` object, where `status` reads `errored` and `reason` is `null`.